**Extended thinking with tool use (Claude API)**

Extended thinking with tool use lets a developer see Claude's reasoning during a workflow that calls tools. On Claude Sonnet 5.5 it reveals how the model decides between a tool and its internal knowledge, how it works through multi-step tasks with several tool calls, and how it interprets tool results and folds them into its answer. Reading that reasoning requires `"display": "summarized"` in the `thinking` parameter. The drawback is that thinking and tools together can increase token usage and response time.